**Starting a Zoom integration without reading all the docs first**

Someone building on Zoom has to pick a surface to build on, work out the shape of the implementation, fix what breaks and find the relevant reference material. A partner-built Claude plugin covers those jobs across planning, building and debugging, and by its README's account it spares the user from reading the entire Zoom documentation tree beforehand. This is the Zoom plugin, found at `partner-built/zoom-plugin` in the anthropics/knowledge-work-plugins repository on GitHub.